`permission_policy`, found at `tools.agent_toolset_20260401.configs.web_fetch.permission_policy`, is an optional block of the `anthropic_beta_agent` resource in the Anthropic Terraform provider, which is in public beta. That resource describes a Claude Managed Agents agent, and this block controls whether the agent's web_fetch tool calls are auto-approved or require confirmation. It has three optional attributes: `always_allow`, `always_ask` and `auto`. The schema lists no nested fields for any of the three. Inside the `web_fetch` config, a policy looks like this:

```terraform
permission_policy = { always_ask = {} }
```